A team, or an AI assistant, sometimes needs a writing standard it can reuse to keep its copy on brand. A practical style guide covering brand voice and tone serves that purpose, and it can be built from editorial rules, positioning, audience needs and approved examples. The Claude marketplace plugin Brand Tone Skills - Automations.app lists the skill that produces such a guide as brand-voice-guide-builder.